When several agents work within one Claude Managed Agents session, a developer may want to follow one of them live or interrupt it. Every agent in such a multiagent session does its work in a thread, and those threads can be listed, streamed, interrupted and archived. The name for them is session threads, a part of multiagent orchestration.